Claude skills cover a wide range of complexity. At one end, a skill is a simple set of formatting rules. At the other, it is a complete workflow that pulls data from multiple sources, analyzes it and generates reports. Whatever the size, the moment to create one is the same: the user has figured out how a task should be done and wants Claude to follow that approach consistently.